The number 21,333 is the `max_tokens` threshold for the long-request check in the Anthropic TypeScript SDK. For a non-streaming Messages request, the SDK turns `max_tokens` into an estimate of how long Claude could take to answer. Any value above 21,333 puts that estimate past 10 minutes, so the SDK throws an `AnthropicError` and the request never goes out.

```typescript
const client = new Anthropic();

// Throws AnthropicError; nothing is sent
await client.messages.create({
  max_tokens: 21334,
  messages: [{ role: "user", content: "Hello, Claude" }],
  model: "claude-opus-5-6"
});
```

The check is skipped when a `timeout` is set on the client or the request.